The target type passed to `errors.As` determines which kind of failure Go code catches from the Anthropic Go SDK. A target of `*anthropic.Error` matches when the Claude API answered with a non-success status code. A target of `*url.Error` matches when the SDK couldn't connect, and that error might in turn wrap a `*net.OpError`. The `err` below comes from a call such as `client.Messages.New()`.

```go
var apierr *anthropic.Error
var urlerr *url.Error
if errors.As(err, &apierr) {
	println("API error, request ID:", apierr.RequestID)
} else if errors.As(err, &urlerr) {
	println("connection failure:", urlerr.Error())
}
```